**Q: I assumed Adspirer's keyword lookup just hands back a list of words, and that I'd have to find cost and traffic numbers elsewhere. True?**

No, the results include those numbers. The `/keyword-research` command in the Adspirer Ads Agent plugin returns keyword suggestions together with search volume, CPC (cost per click) ranges and budget guidance. You follow the command with a plain description of the business, as in this example from Adspirer's listing in the Claude marketplace:

```
/keyword-research emergency plumbing business in Chicago
```

Keyword research is one of four areas that the plugin's 91 tools span, alongside campaign creation, performance analysis and budget optimization.